**The review queue as a file and as a record**

Among the skills in the Claude for Law School Clinics plugin (`legal-clinic`, in Anthropic's claude-for-legal GitHub repository) is supervisor-review-queue, which holds law students' output until the supervising professor approves it for release to clients or courts. When a clinic has chosen the formal review queue, the queue is stored at `references/review-queue.yaml`. An entry looks like this:

```yaml
- id: Q-001
  type: "draft"  # intake | draft | memo | status | client-letter
  client: "[name or ID]"
  student: "[name]"
  submitted: [timestamp]
  flags:
    - rule: "Court filing"
      detail: "Eviction answer — always queued"
  content_path: "[path to the document]"
  status: "pending"  # pending | approved | edited-approved | returned
```

The `id` identifies the item, and `type` takes one of five values: intake, draft, memo, status or client-letter. The `client`, `student` and `submitted` fields say whose matter it is, which student submitted it and when. Each flag pairs a `rule` with a `detail`; in the entry above, the rule is "Court filing" and the detail explains that an eviction answer is always queued. The `content_path` field points to the document itself, and `status` is one of pending, approved, edited-approved or returned.

Every action taken on the queue is logged. The skill treats approval logs as clinic records. They document that a licensed attorney, solicitor, barrister or other authorised legal professional in the clinic's jurisdiction reviewed the student's work before it went to a client or court. According to the skill, that documentation matters for two purposes: the clinic's own compliance and the evaluation of students.